**Confirming that a region offers the Claude models**

Whether AWS offers a given Claude model in a given region is something to verify first when deploying Claude Desktop on 3P with Amazon Bedrock. AWS publishes a list of models by region, and the administrator should consult it for each model to be deployed ahead of enabling them. The region to look up is the one that will be set as `inferenceBedrockRegion`.